**Two services to hook up in Claude Tag: an open status API and a metrics API that wants a key. I assume I allowlist both hosts first and then add the key on top?**

Only the status API needs allowlisting. In a Claude Tag Bundle, authentication decides which tool you use. A service that needs no credential, like your status API, gets an allow domain entry, which is a rule that lets Claude's network requests through to the hosts that it names. A service that needs a key or password, like your metrics API, gets a credential instead.

You can skip the extra allow entry for the metrics host, because requests that a credential matches need no domain entry. The Claude Tag API, which manages domain entries, is a beta for Claude Enterprise organizations only.